**The Changes card in a Claude Code cloud session**

The **Changes** card sits in the panel beside the chat in a Claude Code cloud session. After Claude pushes its changes to a branch, the card shows how many lines were added and how many were removed across the session, in a form such as `+42 -18`. Those counts are clickable, and clicking them opens the diff view, where you review the changes and can comment on specific lines.